An observatory's booking assistant tells Claude that a telescope exposure has begun. One second later, with that request still in flight, the exposure fails because of clouds. The developer plans to append the failure as a second `user` message straight after the first.

That plan doesn't work with async tools on the Claude API, where a call gets a running result first and its output later as a late result. Two results for the same call need a response from Claude between them. The API merges consecutive `user` messages, so the two would become one message with nothing separating the results.

The application should hold the failure until the response to the in-flight request comes back, and then include it in the message after that response. The order in `messages` becomes the running result, Claude's response, and then the late result.